A managing partner, Daniel, has one question before his associates try an AI tool for tracking regulations: could it send or file something, or reach a legal conclusion, without a lawyer seeing it?

The README of the `regulatory-legal` plugin in Anthropic's claude-for-legal repository addresses this directly: "Every output is a draft for attorney review — cited, flagged, and gated — not a legal conclusion." It divides the labor. The plugin reads the documents, applies the user's playbook, finds the issues and drafts the memo. A lawyer reviews, verifies and decides.

Two further statements bear on Daniel's concern. According to the README, privilege markers are applied conservatively so that nothing waives by accident, and consequential actions such as filing, sending and executing are gated behind explicit confirmation. An associate would have to confirm before any of those steps happened.